**Q: I'm displaying previews of Glean search hits. Each snippet object has a field literally called `snippet`, so that's the one to show, isn't it?**

Use `text` instead. Each entry in a Glean SearchResult's `snippets` array is a match-centered preview shaped `{"text": "...", "snippet": "..."}`. The enterprise-search skill's API reference in anthropics/claude-tag-plugins says to prefer `text`, because `snippet` is deprecated and may contain highlight markers.

A SearchResult has four other fields. `title` is the document title, `url` is a permalink to the document in its source system, and `document` is the Document object. The per-result `trackingToken` should be kept, since it is what you send when submitting feedback on that result to `/rest/api/v1/feedback`.